At a small e-commerce company, one engineer logs in and relaunches the Claude Code session host by hand whenever a teammate complains that work is queued. She wants to automate this before connecting production systems.

For runners in a Claude Code self-hosted environment (public beta, Team and Enterprise plans), that job belongs to a supervisor, such as Kubernetes, Docker, systemd or her own script. She should configure it to do three things:

* restart the runner whenever it exits
* wait longer between restarts when the runner keeps exiting right after it starts
* tell someone when that keeps happening, since a failed start needs a person to read the output and fix the cause

In production, the supervisor should restart the runner on a fresh disk, in a new container or VM. On-demand runners are excluded from restarts, because their work order is single-use.